An analyst at an insurance broker owns a Plugin that her colleagues like. Their Claude Enterprise administrator, Femi, copies its ID and tries to mark it as required for the claims group through the API. The response is 404, although he has checked the ID twice.

The cause is ownership. The Set Plugin Installation Setting endpoint of the Claude Plugins API (`POST /v1/organizations/plugins/{plugin_id}/installation_settings/{target}`) writes settings for organization-owned Plugins. A member-owned Plugin has shares instead of installation settings, so this path returns 404 for one. The analyst's Plugin is member-owned, so it has no installation setting for Femi to write.

When his script meets a 404 on this path, Femi should check whether a member or the organization owns the Plugin. The Plugins API is limited to Claude Enterprise organizations and is unavailable where HIPAA readiness is enabled.